A freelance developer working for a candle maker is told, "Let customers put things in a basket," and looks for the matching feature to install in the shopping agent. In the anthropics/commerce-agents reference there is no such add-on, because cart, checkout and presentation are not flows, the units that get added one at a time. Every agent already carries those tools, and their rules live in the static prompt and the tool descriptions. The layer table is in the commerce-architecture skill.

For that reason, the `/add-commerce-flow` command in the commerce-builder Claude Code plugin treats a request to "add cart" or "add UI" differently. It means checking the agent's base tools, such as `add_to_cart` and `checkout` for a shopping agent, and pinning their behaviors in eval cases. One pinned behavior is that "make it three" updates the cart line, checked with `cart_item_count`.